**Matching MCP tool output to its call in Managed Agents on Amazon Bedrock**

After an agent invokes a tool from an MCP (Model Context Protocol) server, the output is recorded in a separate event. A client pairs it with the original `agent.mcp_tool_use` event through `mcp_tool_use_id`, checks `is_error` for failure, and reads the blocks in `content`, which may be text, images, documents or search results. A null `processed_at` shows that the result is still in the queue. In the beta List Events response, this event is `agent.mcp_tool_result`:

```
GET /anthropic/v1/sessions/{session_id}/events?types[]=agent.mcp_tool_result
```